The new version of Claude projects, in public beta on Team and Enterprise plans, works with different seats depending on the plan. On a Team plan, every seat works with it. On an Enterprise plan, the supported seats are Premium seats, Standard seats, and usage-based seats other than Lite. A Lite usage-based seat is therefore the exception on Enterprise.